**Will members notice this blocked upload?**

The answer turns on whether the plugin is pinned, meaning that a new version is served only when someone chooses it. With a pin in place, the served version stays with members while a newer version is held up by its content scan. Without one, an upload can cost members the plugin. In a Plugins API release pipeline, the pinned case is what you have at every new build, and the unpinned case can arise during the setup.